**Is Claude Science a browser tool? I assumed I'd log in on a website like any other chatbot.**

No, Claude Science is a local app. Anthropic's Claude Science product guide lists macOS and Linux as the systems where it runs, and says it sits next to the lab's data and compute. Work does not have to stay on that one machine, though: the app dispatches jobs to SSH, SLURM or cloud compute. SSH is a way of connecting to a remote machine, and SLURM is a job scheduler for compute clusters. The browser product you are picturing is Claude Chat, the chat interface available at Claude.ai.